**Briefing for a budget owner: what an advisor model buys**

Engineering has proposed adopting the advisor tool, a beta feature of the Claude API (header `advisor-tool-2026-03-01`). This briefing explains the cost reasoning.

Two models share the job. The executor is fast and comparatively cheap, and it generates most of the output. The advisor is more capable and is consulted partway through for a plan or a change of course. The aim is quality close to what the advisor model would deliver working alone, with the bulk of tokens generated at the executor's rates.

The expected effect depends on the model in use today:

| Current executor | Advisor added | Expected effect |
| --- | --- | --- |
| Sonnet, on complex tasks | Opus | Total cost stays similar or drops |
| Sonnet, on complex tasks | Claude Fable 5.2 | Greatest quality lift |
| Haiku | Opus or Fable | More than Haiku alone, less than a larger executor |

Two cautions apply. The benefit narrows as the executor's capability gets closer to the advisor's. Results also differ from task to task, so approval should follow an evaluation on our own workload.

The shape of the work matters as well. The arrangement pays off in long-running agentic jobs, including coding agents, computer use and multistep research pipelines, where most steps are mechanical and a great plan is crucial. It suits three situations less well: single-turn questions and answers, which involve nothing to plan; pass-through model pickers, where users have already chosen their own balance of cost and quality; and workloads in which every turn needs the full capability of the advisor model.